A QA engineer adds a test for a Claude Code mod that logs events through a capability another mod supplies. She registers a hook to answer those calls, and the test fails before anything runs, complaining that nobody provides what she hooked.

A mod is a Claude Code plugin whose behaviour lives in a hooks module, and it can add a noun, a member of `$` such as `$.telemetry`, for other mods to call. A test of a mod that calls another mod's noun has to seat a provider for that noun. The provider is an inline plugin whose `engine.create` hook adds the noun.

When no provider is loaded, the `$` build refuses the hook and names the noun that nobody provides, which is the error she saw. She seats the inline provider and reruns the tests with `claude plugin test`.